`test/fixtures/aws-sigv4-suite` is a directory of test fixtures in anthropics/sandbox-runtime, the GitHub repository for Anthropic Sandbox Runtime (srt), a tool that enforces filesystem and network restrictions on processes at the OS level. The directory holds a subset of the official AWS Signature Version 4 test suite, known as `aws-sig-v4-test-suite`, and not the whole suite. The files were vendored, meaning copied into the repository, from the copy that boto/botocore ships under `tests/unit/auth/aws4_testsuite`. They are covered by the Apache License 2.0, and the fixtures' README points readers to NOTICE for the licence.